**I was going to start my skill's description with "Use this skill when..." since it reads like an instruction. Is that the recommended style?**

No. The skill-development skill in Anthropic's plugin-dev toolkit advises the third person, so "This skill should be used when..." replaces "Use this skill when...". It also says the `name` and `description` in the YAML frontmatter of `SKILL.md` determine when Claude will use the skill, and that they should be specific about what the skill does and when to use it. The frontmatter of skill-development itself follows that pattern. Its name is shown here with the start of its description:

```
name: skill-development
description: This skill should be used when the user wants to "create a skill", "add a skill to plugin", ...
```